**Four mistaken beliefs about gateway credentials on self-hosted Claude Managed Agents**

Each belief below concerns a self-hosted Claude Managed Agents server whose model calls go to an inference provider you configured, such as a model gateway that you run.

**"The log says the credential resolved, so my models work."** After a restart, a line such as `level=INFO msg="upstream credential resolved" provider=bedrock` tells you the server found a credential for that provider. Whether your account has a given model enabled is a separate matter. If it doesn't, the first turn that uses the model produces a `session.error`.

**"Entra ID tokens tell the gateway which user is calling."** With the `azure` credential supplier, the token is issued to the server's own Azure identity and names no person. A gateway that has to know the person needs the `oauth_exchange` supplier, in which a callback that you build receives the `principal`, meaning the caller that created the session.

**"I can assign the app role whenever I like."** If the gateway's app registration requires an app role, the server's Azure identity (set up as for Entra ID under Microsoft Foundry) should have it before the server starts. An assignment made afterward counts only once the server gets another token. Run a turn through the gateway under the identity your servers will use before depending on `azure`.

**"The server always keeps the token it gets from `oauth_exchange`."** If the OAuth token endpoint's reply omits `expires_in` and the token carries no `exp` claim, the server sends the token to the gateway without storing it, then asks for a new one on every model call.